`$session->id`, the ID returned when PHP code creates a Claude Managed Agents session, is the final segment of that session's trace URL on `platform.claude.com`.

```php
echo "Trace: https://platform.claude.com/workspaces/default/agents/sessions/{$session->id}\n";
```

The word `default` in the path names the workspace and is correct only when the API key is in the Default workspace. With a key from any other workspace, that workspace's ID replaces it.